The Compliance API retrieves; it doesn't block. A Claude Enterprise organization calls it after the fact to collect activity, chats, files, projects, session transcripts, and users for audit and export. By that point the request has already been handled, so the Compliance API isn't the tool for refusing a prompt in real time. That task belongs to Inference hooks, which ask the organization's AI security server, an HTTPS service, for an allow or deny verdict before inference runs.